**Q: My Python voice bot streams Claude to ElevenLabs sentence by sentence, and sometimes the last words never get spoken. Why?**

The trailing text is probably still in your sentence buffer. In the Claude Cookbook's sentence-by-sentence ElevenLabs pattern, the streaming loop sends text to text-to-speech only once punctuation (`.`, `!`, `?`) marks a sentence as complete. If Claude's reply ends without closing punctuation, those words stay in `sentence_buffer`. After Claude's stream ends, make one final text-to-speech call, guarded by `if sentence_buffer.strip():` so that it runs only when text remains.

```python
if sentence_buffer.strip():
    audio_gen = elevenlabs_client.text_to_speech.stream(
        voice_id=VOICE_ID,
        output_format="mp3_44100_128",
        text=sentence_buffer.strip(),
        model_id="eleven_turbo_v2_5",
    )
    sentence_audio = io.BytesIO()
    for chunk in audio_gen:
        sentence_audio.write(chunk)
    audio_chunks.append(sentence_audio.getvalue())
```

This block belongs after the loop that reads Claude's stream, not inside it.